A newly appointed Primary Owner at a software company on Claude Enterprise spent a morning deciding which plugins are hidden, available to install, installed for everyone, or required. She then ticked off her whole checklist, including connectors, command-line rules, activity export and public listings.

Those four items are still open. In a Claude Team or Enterprise organization, plugin availability governs which plugins members can use in claude.ai and Cowork, and each of the other areas has a separate control:

- **Connectors** are chosen at **Organization settings > Connectors**, which decides which ones members can add.
- **Claude Code policy** for the command line is set with managed settings.
- **Monitoring** exports members' Cowork activity to the organization's OpenTelemetry collector.
- **Directory submissions** go through the developer portal, which the **Directory** item in organization settings opens for members with permission to submit.

She needs to visit each one in turn.